**`mail:read` and `mail:read:admin`**

`mail:read` and `mail:read:admin` are read scopes in the Mail category of Zoom's classic OAuth scopes. They differ in whose mail they reach. `mail:read` reads the content of the user's own mailbox. `mail:read:admin` is described as "Read all mailboxes' content under the account, and account level settings." Both definitions appear in the classic scopes reference of the Zoom plugin, held in the `anthropics/knowledge-work-plugins` repository.